**`thinking` and `output_config` together in one TypeScript call**

`thinking` and `output_config` are request fields of the regular `client.messages.create` method in the Claude API TypeScript SDK. The first selects adaptive thinking and asks for summarized reasoning text. The second sets the effort level. Sent to Claude Opus 5.6 with a `max_tokens` of 16000 and a `messages` array, they form a complete adaptive-thinking request:

```typescript
import Anthropic from "@anthropic-ai/sdk";

const client = new Anthropic();

const response = await client.messages.create({
  model: "claude-opus-5-6",
  max_tokens: 16000,
  thinking: { type: "adaptive", display: "summarized" },
  output_config: { effort: "high" },
  messages: [
    { role: "user", content: "How many minutes are in 17 days?" },
  ],
});
```